Denise runs a two-person wealth practice and loses most of her mornings to gathering notes before clients arrive, then loses her evenings writing up what was said. She wants help with that work without abandoning the software her practice already runs on.

Financial Advisors is a plugin listed on the Claude marketplace at claude.com/marketplace/plugins/financial-advisors, and it is aimed at this kind of workload. Its listing describes it this way: "Prep for client meetings, handle follow-up, and pull briefs together from the tools you already use." That covers the three parts of Denise's problem: getting ready beforehand, dealing with what comes after, and assembling briefs from existing tools.

The plugin works with both Claude and Claude Code, so Denise can use Financial Advisors in either of those two products.